Two items remain on the to-do list for a fishing-charter booking assistant. The owner wants a record of model consumption per conversation, and the agent has to call the developer's own tide-and-availability lookup. Unsure which signals to watch, the developer has been logging everything and searching by hand.

The assistant runs on Claude Managed Agents, where each run is a session with an event stream, and each item maps to one event type in that stream:

- `span.model_request_end` is where usage lands. The consumption record is built from these events.
- `agent.custom_tool_use` appears when the agent calls a custom tool, such as the lookup. Runtime code must handle each one.

So the event loop gets a branch for each. The stream is opened before the kickoff event is sent, and both branches run until the loop reaches a break condition such as `session.status_terminated`.